### Measuring how much history was condensed

*I assumed Claude Managed Agents trims long conversations silently, so I was going to infer it from sudden drops in input tokens. Is there a better signal, ideally with a number?*

There's no need to infer it, because the platform reports it directly. Whenever the conversation history is summarized so that it fits the context, Managed Agents emits an `agent.thread_context_compacted` event. The number you want is its `pre_compaction_tokens` value, which tells you how much was squeezed. Add a branch to your event handler that matches on the type `agent.thread_context_compacted` and records `pre_compaction_tokens` along with the event's `id` and `processed_at`. That gives you a log of when each summarization took place and how large it was.